**What are BrowseComp and DeepSearchQA, and how did programmatic tool calling do on them?**

Both are agentic search benchmarks, which test multistep web research and complex information retrieval. On benchmarks of this kind, adding programmatic tool calling on top of basic search tools raised performance by an average of 11 percent and used 24 percent fewer input tokens. Programmatic tool calling is the Claude API feature in which Claude writes code that calls tools inside a code execution container, so data can be filtered or processed before it enters the context window. Keep the scope in mind when quoting the figures: they describe agentic search benchmarks, and the 11 percent is an average.